**How do I kick off the Zoom login for a user in an Express app?**

The OAuth flows guide in the partner-built Zoom plugin (Anthropic's knowledge-work-plugins repository) begins User Authorization OAuth with an Express `/auth` route. The route builds the authorize URL, adds four query parameters and redirects the browser:

```javascript
app.get('/auth', (req, res) => {
  const state = crypto.randomBytes(16).toString('hex');
  req.session.oauthState = state; // Store for verification

  const authURL = new URL('https://zoom.us/oauth/authorize');
  authURL.searchParams.set('response_type', 'code');
  authURL.searchParams.set('client_id', process.env.ZOOM_CLIENT_ID);
  authURL.searchParams.set('redirect_uri', process.env.ZOOM_REDIRECT_URL);
  authURL.searchParams.set('state', state);

  res.redirect(authURL.toString());
});
```

Setting `response_type` to `code` asks Zoom for an authorization code. The client ID comes from the `ZOOM_CLIENT_ID` environment variable, the redirect URI from `ZOOM_REDIRECT_URL`, and `state` is a random value that the callback checks later.